Delete Bundle Domain, a beta Claude Tag method in the Claude API, changes how certain requests are decided. While a Bundle Domain exists, it allows or blocks requests. Once the method has deleted it, those same requests are decided by whatever else covers them. The method is called with `DELETE /v1/organizations/claude_tag/bundles/{bundle_id}/domains/{domain_id}`.